**When the client material is scattered across Drive**

Tomás sells commercial solar installations. Everything he knows about a prospect lives in Google Drive: notes from the discovery call, the prospect's request for proposal (RFP), a competitive analysis, and proposals from earlier deals. He has been copying paragraphs from each file into a chat window by hand and keeps missing pieces.

The Google Drive integration in Claude removes that copying. Once Tomás enables it, Claude can search his Drive and pull from the discovery notes, the RFP, the competitive analysis and past proposals when it builds a sales proposal deck. The slides then draw on his actual client materials.

He enables the integration first, then describes the deck that he needs. Claude gathers figures from several documents at once, and one may come from an older file version, so he checks prices and quoted results against the originals before presenting.